**Q: Debugging an agent: my one-turn system note seems to vanish as soon as I send tool output back. No human has spoken since. Why is it gone?**

Tool output travels in a `role: "user"` message, and that is enough. In the Claude Messages API, a turn-scoped system message (`clear_at: "next_user_message"`, in beta behind the `mid-conversation-system-clear-at-2026-08-21` header) is cleared once any `user` message comes after it in `messages`. A message containing nothing but `tool_result` blocks counts.

Starting with that request and on every later one, the note renders nothing, meaning the model does not receive its text, and it costs no input tokens. It still occupies its slot in the array, and you should keep it there. If Claude needs the note on the next step as well, append a fresh copy after the tool results.